**Why untracked local rules can wait for trust in Claude Code**

Rules in an untracked `.claude/settings.local.json` may still be held at first, just as project settings are, when you start Claude Code outside your configuration home (the home directory, or one whose `.claude` subdirectory you set as `CLAUDE_CONFIG_DIR`). Claude Code won't run git before trust exists, whether from accepting the dialog for the folder, from a parent whose trust reaches it, or from a `-p` or SDK session. An untracked file, or a file outside any repository, then takes effect though that exact folder was never trusted. Git is what separates your file from a repository-supplied one.